By the time a budgeted Claude Managed Agents session pauses, it has usually spent a little more than its cap, since the model request that crossed the limit ran to completion. A session capped at $8.00 might stop at $8.07, and a raise to $8.05 (`"805"` cents) would then be refused with a 400 for not exceeding the consumed cost. To avoid that, compute the raised cap from the reported `usage.list_cost` instead of the previous `max_list_cost`.